Reviewing a pull request for a piano-tuner dispatch app, a maintainer sees a `sudo chown` line with an unfamiliar number and suggests deleting it as clutter. The author can't recall why it is there.

The line is required. The Docker Compose install of MCP tunnels on Claude Platform (research preview) with programmatic access begins by preparing the deployment directory:

```bash
mkdir -p mcp-tunnel/{config,data}
cd mcp-tunnel
sudo chown 65532:65532 data
```

The first command makes `config/` and `data/` under `mcp-tunnel/`, and the second moves into it for the remaining steps. The third exists because the containers run as the non-root UID `65532` and need write access to `data/`. That folder is where the setup component, which provisions the tunnel's credentials, writes its output through `--output=dir:/data`. The maintainer keeps the line and adds a comment explaining the UID.